Four extra months of reliable knowledge and a smaller bill are available without giving up the 1M context or 128K max output of Claude Mythos 5.1. That verification-only model charges $10 / $50 per million input / output tokens, has a June 2026 cutoff and defaults to `high` effort on the Claude API. Two alternatives reach October 2026 and default to `medium`: Claude Opus 5.6 at $4 / $20, and Claude Sonnet 5.6 at $2 / $10.